**The prefix check case test: limits of the result**

The prefix check case test sends a conversation with a changed `system` prompt, the `thinking-binding-controls-2026-08-01` beta header, and no `prefix_mismatch_behavior`, to see whether an invalidated thinking block causes a 400 error or none. On Claude Fable 5.1, Claude Opus 5.5, Claude Sonnet 5.5, and Claude Haiku 5.5, both are possible on the Claude API. The result describes that one request and promises nothing about later ones. Code should handle both cases: catch the 400 error, and watch for failing thinking that reached Claude.